**I turned off `inline_agents` under `subagents`. That covers the whole team in Claude Managed Agents, doesn't it?**

It covers only that block. In Claude Managed Agents (beta), a lead agent's `multiagent_20261001` config holds a `subagents` block for direct delegation and a `workflows` block for workflow runs, which handle work with many pieces. Each block carries its own `inline_agents` setting. To restrict the lead to the agents you list, and no inline ones, disable the setting in both places. With the Python SDK, pass this as the `multiagent` argument of `client.beta.agents.create`:

```python
multiagent={"type": "multiagent_20261001",
            "subagents": {"type": "enabled", "predefined_agents": [reviewer.id, test_writer.id, {"type": "self"}],
                          "inline_agents": {"type": "disabled"}},
            "workflows": {"type": "enabled", "predefined_agents": [reviewer.id],
                          "inline_agents": {"type": "disabled"}}}
```

Here `reviewer` and `test_writer` are agents you created earlier with the same method.